After several hours of back-and-forth, an electronics hobbyist's circuit-design helper gives weaker answers than it did at the start, and the thread is creeping toward the most text the model can take in. The developer suspects these are separate bugs.

Both come from a growing conversation, and compaction on Claude Platform addresses both. Compaction summarizes older context as the context window limit approaches, which extends the effective context length of long-running conversations and tasks. It also keeps the active context small by replacing older content with a concise summary. That second effect matters because response quality degrades as a conversation grows.

The automatic form is threshold compaction, in beta. On a Messages API request, send the beta header `compact-2026-01-12` and set `context_management` to `{"edits": [{"type": "compact_20260112"}]}`. Summarizing starts at 150,000 input tokens by default, and each response must be appended to the message list.